**I'm writing a mock for my tests. What does a successful external key deletion look like on the wire?**

The Claude API's Delete External Key endpoint (`DELETE /v1/organizations/external_keys/{external_key_id}`) answers with HTTP 200 and a JSON body like this one:

```json
{
  "id": "ekey_01AbCdEfGhIjKlMnOpQrStUv",
  "external_key_id": "ekey_01AbCdEfGhIjKlMnOpQrStUv",
  "type": "external_key_deleted"
}
```

The External Key ID in this example begins with `ekey_`. Give `id` and `external_key_id` the same value in your mock, since they always match in real responses. Have the code under test read `external_key_id`, because `id` is deprecated. The `type` field is `"external_key_deleted"`.